**`hasTrustDialogAccepted` in `~/.claude.json`**

`hasTrustDialogAccepted` is a per-project value in `~/.claude.json`. Setting `projects["<path>"].hasTrustDialogAccepted` to `true` trusts a folder without showing a dialog, where `<path>` is the folder Claude Code keys the trust on. With that trust in place, Claude Code will run the `headersHelper` (the command that generates connection headers) of a Model Context Protocol (MCP) server declared in that project's `.mcp.json` or at local scope.

```json
{
  "projects": {
    "<path>": {
      "hasTrustDialogAccepted": true
    }
  }
}
```